The coordinator's tool list looks clean, yet a freight-quote startup gets a 400 whenever it creates a session. Conversations opened earlier keep running normally.

A custom tool name elsewhere in the team can explain this in Claude Managed Agents (beta). Creating a session is refused with a 400 when a custom tool named `ant__...` is present on any of these:

- the session's agent, after any overrides are applied;
- an agent in its roster, the agents the coordinator delegates to;
- an agent in `workflows.predefined_agents`, the list available to dynamic workflow runs.

Existing sessions with such a tool go on, which matches the symptom. The developer checks each worker agent and finds `ant__rate_table` on a rostered pricing agent. An agent with such a tool accepts only an update that sends `tools` with no `ant__` name, so he renames it in an `agents.update()` and creates the session again.